# Code review: a PR Steward bot list

A teammate proposed this `.claude/skills/steward/SKILL.md` so that PR Steward, the Claude Code feature that attempts to fix failing checks on pull requests, would handle bots' pull requests in a github.com repository:

```markdown
House rules below.
---
name: steward
steward:
  bot_authors: ["renovate[bot]", "bot:claude"]
  max_usd_per_pr: 75
  allow_auto_merge: true
---
```

**Line 1.** Remove this text from the top. The front matter has to begin on the file's first line.

**`"renovate[bot]"`.** Entries take the form `bot:` followed by the login without `[bot]`, so this one becomes `"bot:renovate"`.

**`"bot:claude"`.** Delete it. PR Steward rejects the entire list when it includes `claude[bot]`. The list is for other services' accounts whose logins end in `[bot]`, and a repository can name up to 20 of them.

**`max_usd_per_pr: 75`.** The key accepts a number from 5 to 50. It sets a separate spending limit for each pull request from a listed bot, covering every PR Steward session on that pull request, and the limit is $10 when the key is absent. An edit can take up to five minutes to apply and reaches a given pull request the next time PR Steward starts on it.

**`allow_auto_merge: true`.** This lets PR Steward start by itself on bot pull requests that have GitHub's auto-merge on, so a fix can merge before a person reads it unless branch rules require a review. Hold it back until we've checked those rules. If we add it later, the bot has to push again to any pull request that PR Steward skipped.

Suggested version:

```markdown
---
name: steward
description: House rules for PR Steward in this repository
user-invocable: false
disable-model-invocation: true
steward:
  bot_authors: ["bot:renovate"]
  max_usd_per_pr: 10
---
```

The file belongs on the default branch. In a repository whose file already has front matter, add just the `steward:` block.